**Q: Which event kicks off the tool, and when does the result go back? Managed Agents async tools, Python.**

In the tutorial client, the trigger is `agent.custom_tool_use`. As soon as that event arrives for `deploy`, the client starts its `deploy` function on a background thread with the event's `id` and `input`.

The `user.custom_tool_result` event is sent only after the tool has finished, whether it succeeded or failed:

```python
try:
    text, is_error = run_deploy(tool_input), False
except Exception as error:
    text, is_error = f"Deploy failed: {error}", True
client.beta.sessions.events.send(
    session_id,
    events=[
        {
            "type": "user.custom_tool_result",
            "custom_tool_use_id": call_id,
            "content": [{"type": "text", "text": text}],
            "is_error": is_error,
        },
    ],
)
```

`call_id` holds the triggering event's `id`, and `run_deploy` is the tool's own code. A failure still gets a result because a call stays open until it has one. The client skips permission checks, so use it only with tools on `always_allow`. Claude Managed Agents is in beta.